**Registering a PowerShell MessageDisplay hook in Claude Code on Windows**

A MessageDisplay command hook, which Claude Code runs as assistant text streams to the screen, can call a PowerShell script on Windows:

```json
{
  "hooks": {
    "MessageDisplay": [
      {
        "hooks": [
          {
            "type": "command",
            "command": "powershell.exe",
            "args": ["-NoProfile", "-ExecutionPolicy", "Bypass", "-File", "${CLAUDE_PROJECT_DIR}/.claude/hooks/plain-display.ps1"]
          }
        ]
      }
    ]
  }
}
```

`-ExecutionPolicy Bypass` lets PowerShell run the local script file, unless Group Policy blocks it. `-NoProfile` skips loading your PowerShell profile so that the hook starts fast.